A hook or permission rule meant to catch Claude Code's file searches on macOS, Linux, or WSL has to look at `Bash` calls, because by default that is how the searches arrive. On those platforms Claude uses `find` and `grep` in its shell, which run embedded builds of `bfs` and `ugrep`. The dedicated tools, Glob for matching file names and Grep for searching contents, are absent from the default tool set there. Windows differs: Glob is included by default.